The certificate requirements of MCP tunnels in Claude Enterprise apply to two items that belong to the organization: its CA (certificate authority) and its server certificate. Each one has to follow the feature's rules, so a compliant CA doesn't excuse a server certificate that breaks them, and the reverse holds too. Revoking a CA that is unused is a different matter, handled as a setup repair.